`ExtraFields` is a map of type `map[string]respjson.Field` inside the `.JSON` metadata struct that Anthropic Go SDK responses carry. It collects every property of the JSON response that the Go struct does not specify, which helps with Claude API features that the SDK does not include yet. Index the map by the property's JSON name and call `.Raw()` to get its raw JSON value:

```go
body := res.JSON.ExtraFields["my_unexpected_field"].Raw()
```